`role: "tool_call"` marks a tool invocation in a trace file, the per-case JSON transcript of an eval built with `/claude-api build-eval` for a Claude app. The turn carries the tool's `name`, the arguments as a pretty-printed JSON string in `content`, and an optional `thinking` field for the reasoning that preceded the call. The output comes next as a separate `role: "tool_result"` turn with string `content`. The two turns look like this:

```json
[
  {"role": "tool_call", "name": "get_quote",
   "content": "{\n  \"symbol\": \"AAPL\"\n}",
   "thinking": "Need the current price."},
  {"role": "tool_result", "content": "{\"price\": 187.42}"}
]
```